During code review on a legislative-tracking tool, a teammate suggests pasting in a dedicated snippet for resuming interrupted web research. The author points out that the hand-written Python loop already resends those turns.

The author is right, with one condition. A manual Claude API loop that handles `stop_reason: "pause_turn"` (the server-side tool loop reached its iteration limit) by appending the response and sending the request again needs no separate resume block. It should still cap its resumes to prevent an infinite loop. A counter inside the existing branch is enough:

```python
if response.stop_reason == "pause_turn":
    resumes += 1
    if resumes > 5:
        raise RuntimeError("giving up: turn still paused after 5 resumes")
    messages.append({"role": "assistant", "content": response.content})
    continue
```

Here `resumes` starts at 0, and `continue` returns to the top of the loop, where the next request is sent.